`AnthropicRuleSetProvider.kt` is the file where each new rule in `anthropic-java-detekt-rules` is registered, and registrations there are kept in alphabetical order. The module, part of the anthropics/anthropic-sdk-java repository, holds custom detekt rules for the Java SDK house style. A newly registered rule also receives a default entry in `src/main/resources/config/config.yml`, again placed alphabetically, with this setting:

```yaml
active: true
```